Business owners think about stock in terms of cash, so a unit count should always come with its dollar figure. Likewise, an item with no sales is a signal to stop buying it, so it should not appear as a reorder recommendation. Both instructions to Claude, to pair units with dollars and to leave zero-velocity items (no units in 28 days) off the reorder list, come from the inventory-planner skill in Anthropic's small-business plugin.